Marketing teams settle for "it's good enough" because "they simply don't have the time to do better," and they get caught in a cycle of managing brand compliance when they could be growing their brands. That diagnosis belongs to Chelsey Susin Kantor. Her fellow co-founder Michael Carter added that a static guideline document cannot contain a modern brand, which he called a massive mosaic of digital touchpoints, narratives and experiences. Both founded brand.ai, the Claude-based brand management company that Anthropic profiled in a customer case study.